Trusted devices are the browsers, computers, or phones that a person registered with Claude as trusted for sensitive actions. The beta Admin API member sign-out for Claude Enterprise, `POST /v1/organizations/users/{user_id}/sign_out`, ends every one of them, and the person must register each device again. It also ends all sign-in sessions on every browser and device. Sessions and trusted devices belong to the person's account, so the effect extends to their other organizations and to any individual plan.